**MCP Tasks, paused scripts and repeat callers at the budget**

MCP Tasks are canceled, and their scripts ended, when they are the only thing running on a thread as a Claude Managed Agents session with async tools hits its budget. The server also ends a script that makes another call after its first budget error, and scripts it had paused because the agent has a lot of unread output. To keep those two kinds, raise or remove the budget before any open call on their thread gets a result. Where the call is waiting on you, change the budget before you answer it.